**I do the books for a crypto company on TRES Finance and need each kind of transaction to land in the right ERP account. What does the TRES plugin for Claude Code offer here?**

Look at `tres-erp-rule-suggestions`, a skill in the TRES Finance Plugin for Claude Code. It guides users through creating ERP accounting rules for crypto organizations on the TRES Finance platform. According to its description in the Claude marketplace listing, the skill maps every transaction type to the correct chart of accounts entries, and it does this with a layered rule engine.